# Porting thread-handling code between SDK languages in Claude Managed Agents

Claude Managed Agents (beta, header `managed-agents-2026-04-01`) gives each agent in a multiagent session its own session thread. Teams that move thread logic from Python to another SDK have to translate both field names and empty values.

| Python / Ruby / Rust | Java | PHP | C# and Go |
| --- | --- | --- | --- |
| `parent_thread_id` | `parentThreadId` | `parentThreadID` | `ParentThreadID` |
| `workflow_run_id` | `workflowRunId` | `workflowRunID` | `WorkflowRunID` |
| `session_thread_id` | `sessionThreadId` | `sessionThreadID` | `SessionThreadID` |
| `status` | `status` | `status` | `Status` |

An empty ID is `null` in the API. It appears as `None` in Python and Rust, `nil` in Ruby, `Optional.empty()` in Java and `""` in Go.

**Parent ID.** Only the primary thread has an empty parent, and any thread with a value is a child. In Go, test for the empty string.

**Workflow run ID.** This field holds a value only on threads that a workflow run created.

**Session thread ID.** This field aims a `user.interrupt` event at one thread. A port that drops it changes behavior, because an interrupt without it reaches every non-archived thread, including the primary. In a session with dynamic workflows, no interrupt ends a run, and one naming a run's thread stops nothing. An interrupt closes pending tool calls on other child threads, but code must not count on that for a run's thread.

**Session status.** The value aggregates all agent activity. It reads `running` when at least one thread is `running`, and a running workflow run can keep it there while none of its threads works. It reads `idle` when no thread is working and one waits on your client.